Claude Cowork is started from the home page by selecting Cowork in the mode picker. For someone who has not tried Cowork before, there are two suggested first steps. One is to install a plugin for their role. The other is to pick an ambitious task that spans many steps, files or sources, which is the kind of work that Cowork is meant to take on.